Meeting transcripts pile up in a city council archive search tool, and its progress bar shows how full a request is by converting words to tokens with a ratio measured on an older Claude model. Since moving to Claude Opus 4.8, the bar understates how much room the transcripts take.

The ratio changed with the tokenizer, the component that splits text into tokens. On the current tokenizer, introduced with Claude Opus 4.7, 1M tokens holds roughly 555k words or 2.5M Unicode characters. Models before Claude Opus 4.7 fit about 750k words in 1M tokens. Claude Opus 4.8 has a 1M-token context window, so the bar should show full near 555k words, or near 2.5M characters if the tool counts characters instead. A 650k-word bundle looks safe under the old ratio but exceeds the new estimate. Both figures are approximations.